Approval logic written with `can_use_tool` and `permission_mode` in the Claude Agent SDK (TypeScript: `canUseTool`, `permissionMode`) becomes a per-tool choice in Claude Managed Agents (beta). Each tool is set to one of `always_allow`, `always_ask`, or `auto`, and calls that pause for approval need a `user.tool_confirmation` event from your client. With `auto`, a call that the server evaluates as safe runs without reaching your client. The field holding the choice is `permission_policy`, spelled `permissionPolicy` in Java and PHP and `PermissionPolicy` in C# and Go.